Only a loopback address is exempt from HTTPS when an agent in self-hosted Claude Managed Agents is pointed at a Model Context Protocol (MCP) server. For any other host, including one on your internal network, the URL has to be an HTTPS URL. This rule governs the server URL that you attach to the agent through the MCP connector.